Entities and securities are the subject of three tools, `find_entities`, `find_securities` and `get_securities`, in one financial research entry of the Claude marketplace. Screening companies has the tool `bigdata_screen_companies`, the events calendar has `bigdata_events_calendar`, and search has `bigdata_search`. All six of these tools are listed for Bigdata.com.